`/ip-legal:takedown --send` is the mode of the takedown skill, in the ip-legal plugin of Anthropic's claude-for-legal repository, that prepares an outgoing DMCA notice. It walks through identifying the work, identifying the infringing material, a fair-use gate (*Lenz*), good-faith belief, and accuracy/authority. After those steps it drafts the §512(c)(3) notice. A gate is a check that must clear before work continues, and a loud perjury / §512(f) gate runs before delivery. Writing the output comes last.